Compaction blocks must survive in the conversation history. Compaction is the beta Claude API feature (Fable / Mythos 5/5.1/5.2, Opus 4.6+, Sonnet 4.6+) that summarizes earlier context on the server, and its `compaction` block has to be sent back on later requests. Saving only the assistant's text loses it. Python code therefore stores the full content and pulls out the text as a separate step:

```python
messages.append({"role": "assistant", "content": response.content})
text = next(block.text for block in response.content if block.type == "text")
```